# Worked example: an afternoon of routine work in Claude Code

A developer has spent the morning in a Claude Code terminal session on an OAuth migration and now turns to an unrelated job, renaming a helper across a few files.

She starts by leaving the old conversation behind:

```text
/clear oauth-migration
```

Claude re-reads earlier conversation on every turn, so the migration history would have kept counting toward her usage throughout the rename. Auto-compaction, which summarizes a session's history, would have stepped in eventually, but by default on most current models it waits until context nears 400K tokens, and usage can climb a lot before that. In the terminal, the name after `/clear` labels the session she is leaving, so she can find it in `/resume` later.

Next she lowers effort, the setting that governs how long Claude thinks:

```text
/effort low
```

She plans to read every edit as it comes, so a faster starting point is worth more to her than extra deliberation. The same choice suits brainstorming or a first sketch.

Partway through, one question turns out to be tricky. She keeps the setting where it is and adds a keyword to that single prompt:

```text
ultrathink: can these two call sites run in the wrong order after the rename?
```

`ultrathink` is meant for the case where only the next message needs deeper thinking.

She also considers the model. The default Opus handles most coding well, while Sonnet costs less on routine work such as this rename. Haiku is a good fit for subagents (helpers that Claude delegates to) doing simple jobs. Had she wanted Claude Fable 5.2, the command is `/model fable`.